A software company archives session transcripts through Claude's Compliance API, and its worker drops an ID from the queue on any 404. One morning every call for sessions that ran on employees' laptops fails, and the queue begins to empty:

```text
Local sessions are not available.
```

Local sessions are the sessions that run on users' machines. Every local session call, the list call included, returns this 404 while those endpoints are unavailable to the parent organization. The response does not depend on the session ID, so it says nothing about whether a particular session was deleted, and the condition can be temporary.

The worker needs a special case for this message: keep the queued session IDs instead of discarding them as it would for a deleted resource.